Resumable Messages don't pass their zero data retention (ZDR) eligibility on to the features they're combined with. The Messages API beta, which continues a paused Claude turn with a resumption token, is itself eligible for ZDR. Message threads and Message Batches are not, and their status is the same in both cases: ineligible when Resumable Messages are used, and ineligible when they aren't.